At a branch office of an architecture firm, the IT generalist moved a machine onto a network segment that greets new devices with a sign-in page. Since then the machine's log has filled with `Poll failed` lines containing `rejecting the malformed poll response`.

The machine is a runner for Claude Code self-hosted environments, in public beta on Team and Enterprise plans. A runner executes Claude Code cloud sessions inside the firm's network and polls a queue for work. The log text means the runner received a work-poll response whose body isn't the JSON the queue is expected to send. One cause is an intercepting proxy or a captive portal answering with its own page, which matches what happened here. If the runner connects through a proxy, the fix is to configure that proxy to pass responses from `api.anthropic.com` through unaltered.